**Many calculations, submitted as a batch**

Imagine hundreds of separate prompts, each asking Claude to compute something by running a script, all to be submitted together. The sandbox remains available for such a workload, and the tool calls cost neither more nor less than they would in ordinary Messages API requests. The way to do it on the Claude API is to include the code execution tool in the requests sent to the Messages Batches API.